**Our default model seems different this week. How do I tell from the compliance feed whether an admin picked a new one or just removed the old one?**

Look at `org_model_default_updated` activities from the Compliance API endpoint `GET /v1/compliance/activities`. One is recorded when an administrator changes the default model setting of an organization or of a role. The `action` field separates your two cases: `"set"` means a default was chosen and `"cleared"` means it was removed. A third value, `"unspecified"`, is also possible, so handle it. When the action is `"set"`, `default_model` names the chosen model. That field is an optional string and may be null, so check for it before reading it.